**What goes in `required_providers` for Anthropic?**

The getting-started configuration in the Anthropic Terraform provider's README declares an entry named `anthropic`, inside `required_providers`, which sits inside the `terraform` block:

```hcl
terraform {
  required_providers {
    anthropic = {
      source  = "anthropics/anthropic"
      version = "~> 0.5.1"
    }
  }
}
```

The entry has two arguments. `source` is set to `"anthropics/anthropic"`, the provider's only official address, and `version` is set to the constraint `"~> 0.5.1"`. Once this is declared, `terraform init` installs the provider from the Terraform Registry. The provider is in public beta, so breaking changes may require updates to your configuration.